# Reference card: which field goes where in a Claude tool entry

Client tools are specified in `tools`, a top-level parameter of a Claude API request. Entries come in three shapes, and fields from one shape don't automatically carry over to another.

| Shape | Examples | How it is declared |
| --- | --- | --- |
| User-defined tool | `get_weather`, `get_stock_price` | `name`, `description` and `input_schema` |
| Anthropic-schema client tool | bash, text editor | A date-versioned `type`; accepted fields depend on the tool |
| Client toolset | computer use, browser use | A single entry without a `name`, standing for a fixed set of member tools |

## Placing the optional properties

Any single tool definition can take optional properties. Four of them are `cache_control`, `strict`, `defer_loading` and `allowed_callers`, and the full set is larger. A client toolset has two levels, the entry and its members, so placement matters:

| Property | Location on a client toolset |
| --- | --- |
| `cache_control` | The toolset entry |
| `allowed_callers` | The toolset entry |
| `defer_loading` | Each member tool |

A developer adding browser use alongside `get_weather` would thus write one named entry and one unnamed entry, and would set `defer_loading` for the browser members individually.

## Status and prerequisites

The feature of defining tools is stable, and supported models include `claude-opus-5-6` and `claude-haiku-5-5`. Its stable status holds on these platforms:

- Claude API
- Amazon Bedrock
- Amazon Bedrock (bedrock-runtime)
- Claude Platform on AWS
- Claude Models on Google Cloud (Anthropic managed)
- Claude Models on Google Cloud (Google managed)
- Microsoft Foundry

The practical prerequisites are a Claude API key plus an SDK or cURL setup that works.